`AnthropicClient client = new();` is the default way to construct a client in the Anthropic C# SDK. With no arguments, it resolves its Claude API credentials from the environment: the `ANTHROPIC_API_KEY` variable, the `ANTHROPIC_AUTH_TOKEN` variable, or a profile created by `ant auth login`. This form is the preferred one for local development, and it keeps the key out of the code.

```csharp
using Anthropic;

AnthropicClient client = new();
```